A ferry operator's timetable assistant is due for maintenance, and the ticket says to bring its Claude API integration up to a later version of the API. The developer assigned to it starts comparing old and new responses by eye, hoping to spot whatever changed.

Claude API versions each have a migration guide, which replaces that detective work. The guides are linked from the API versions page, available as Markdown:

```bash
curl https://platform.claude.com/docs/en/api/versioning.md
```

The developer finds the target version there, opens its migration guide and works through it against the assistant's code. These guides concern versions of the API. A change of Claude model is covered by the per-model migration guides, listed at `https://platform.claude.com/docs/en/about-claude/models/migration-guide.md`.